**A permission setting missing from the app's list**

Gareth, a backend developer, works in the terminal with `dontAsk` as the permission mode for some Claude Code sessions. He opens the Code tab in Claude Desktop, looks through the mode selector, and can't find it.

The two interfaces offer different sets of permission modes. The Claude Code CLI has all of them, `dontAsk` included, chosen with the `--permission-mode` flag. The Desktop Code tab offers Manual, Accept edits, Plan, and Auto, with Bypass permissions as a further mode that depends on the plan and its settings.

Desktop offers `dontAsk` under one condition: it has been set as the default mode. Gareth can make `dontAsk` his default to get it in the Code tab, or keep those particular sessions in the CLI.